**I assumed a Claude Managed Agents agent always goes silent until its tool calls return. Is that still how it has to work?**

No. Async tools for Claude Managed Agents launched in beta on December 9, 2026. With them turned on, the agent can keep working and respond to your messages while its tool calls run.

You opt in when you create a session, by setting `async_tools` to this value:

```json
{"async_tools": {"type": "enabled"}}
```

One warning came with the launch: async tools change how your client answers tool calls. Don't add the setting to an existing integration and expect its tool-handling code to stay correct. Read the "Async tools in Claude Managed Agents" guide first, and update your client to match before you enable the feature.